**Q: A colleague told me business-pulse goes beyond finance and even catches unsigned contracts and support tickets. Is she right?**

She is. If they are connected, the business-pulse skill in Anthropic's small-business plugin reads unsigned DocuSign envelopes, flagged once they are more than a few days old, and open tickets and escalations from Zoho Desk. HubSpot supplies pipeline by stage, deals moved or closed, deals gone cold and new leads. Google Calendar supplies key meetings, deadlines and events this week and in the next 7 days. From Gmail or Microsoft 365 come threads flagged urgent, customer complaints and time-sensitive requests. Urgent internal signals come from Slack or Teams, or from RingEx Chat if it is connected.